An application that needs to learn in code which `thinking.type` values a Claude model supports can look at `capabilities.thinking.types` in the Claude Platform Models API, treating every key independently of the others. A request may still fail when its type is supported, since other settings such as the effort level also count. Claude Haiku 5.5 shows this: it takes `"disabled"` at `low`, `medium` or `high` effort but gives a 400 error at `max`.